Greg is a partner at an accounting firm that keeps adding clients who use Ramp. He dreads the idea of his staff juggling a separate sign-in for every business they serve.

NumbersGame Ramp, the Claude marketplace plugin for reading clients' Ramp spend next to their QuickBooks Online or Xero books, is built for firms with many clients. One Numbers Game login covers every client business that the firm connects, with one Ramp entity per company. The coverage depends on connecting: a client's business is included once the firm has connected it, and each client's Ramp admin approves read-only access on Ramp's own consent screen. The plugin's tool list includes `list_ramp_businesses` and `list_ramp_entities`.